**Token counting for Claude on Microsoft Foundry?**

*Running Claude through Microsoft Foundry. Can I size a prompt before sending it? Which models?*

Yes, and all of them. On Microsoft Foundry, token counting is available through the Messages API for all models. The feature tells you how many input tokens a message contains before you send it to Claude, which helps with managing rate limits and costs, routing between models, and fitting a prompt to a target length.

Keep in mind that the result is an estimate. The number of input tokens actually used when the message is created might differ by a small amount, so leave some margin if you are fitting a prompt to a tight limit.